**Q: Getting `code=201` from Zoom in an app where users sign in and grant consent. What now?**

A: Refresh the token and retry the request. An app that acts per user with user consent is a User OAuth app (authorization_code / PKCE), and for that app type the Token + Scope Playbook advises refreshing tokens and retrying on `code=201` "Access token is expired." The playbook is a troubleshooting file in the rest-api skill of the partner-built Zoom plugin, in Anthropic's knowledge-work-plugins repository.

The advice appears in the playbook's fourth step, on token expiry and refresh. That step treats Server-to-Server OAuth apps separately: their access tokens expire quickly, so they should be refreshed on the server and cached with a buffer.